**Recipe: keep a Rust tool loop going after a fallback**

*Goal.* A trip-planning agent written with the Claude API Rust SDK (the `anthropic` crate, in beta) should continue working when `claude-opus-5-6` refuses a turn. A server-side refusal fallback is a beta feature in which the API hands a refused request to a fallback model. On a platform that lacks it, the program has to retry on the fallback model itself.

*Step 1: send through the beta client.* Beta features use `client.beta().messages()` together with types from `anthropic::types::beta::messages`.

*Step 2: name the beta and set the field.* The beta name is `server-side-fallback-2026-07-01`, and it goes with `BetaFallbacksParam::Default`.

```rust
use anthropic::types::beta::messages::{BetaFallbacksParam, BetaMessageParam, MessageCreateParams};

let params = MessageCreateParams::new("claude-opus-5-6", [BetaMessageParam::user("Hello")], 16000)
    .add_beta("server-side-fallback-2026-07-01")
    .fallbacks(BetaFallbacksParam::Default);
let message = client.beta().messages().create(params).await?;
```

*Step 3: look for the marker.* Walk `message.content` and test `block.kind() == "fallback"`. A block that passes marks the point where the refusing model stopped contributing.

*Step 4: clean up, then act.* Any thinking and any tool calls positioned ahead of that marker belong to the model that refused. Take them out of `message.content`, and leave the `fallback` block itself where it is. Only after this edit should the loop call `tool_uses()` to collect the calls to run, or `add_message()` to append the reply to the conversation.

*Why the order matters.* If the agent read its tool calls first, it would be working from a list that still included calls made by the refusing model.